A hobbyist's car-maintenance helper glues every past question and answer into one long string, labels the parts "Me:" and "Bot:", and sends that string as a single user message. The Claude Messages API has a structured way to continue a conversation, built on alternating turns.

After each response, the app takes the response's `content`, leaves it unchanged, and appends it to `messages` with the `assistant` role. The next `user` message goes after it, and then the next request is sent. In Python:

```python
import anthropic

client = anthropic.Anthropic()
messages = [{"role": "user", "content": "My brakes squeal when cold."}]

reply = client.messages.create(
    model="claude-opus-5-6", max_tokens=1024, messages=messages
)
messages.append({"role": "assistant", "content": reply.content})
messages.append({"role": "user", "content": "Is it safe to drive?"})

reply = client.messages.create(
    model="claude-opus-5-6", max_tokens=1024, messages=messages
)
```

Keeping `content` unchanged matters because it can hold `thinking` and `tool_use` blocks, which must go back as they came during tool use.